An associate converts research notes into Word and sends them to his managing director, who replies that stray pound signs and asterisks appear all over the headings. He wants the finished document to look like a published report.

The initiating-coverage skill from Anthropic's equity-research plugin (anthropics/financial-services) addresses this in Task 5, where Claude builds the final .docx from markdown notes, an Excel model and chart images. No markdown syntax such as `#`, `##` or `**` may remain visible. The skill also requires professional fonts (Calibri, Arial or similar), headers and footers with page numbers, and section breaks between major sections. All 25-35 charts and 12-20 tables go inline with the text, and charts must be embedded images, not just file paths.